**Messaging a finished subagent in Claude Code**

A subagent that has completed its work can still be reached in Claude Code from version 2.1.319 on. Neither its dropping off the list nor a restart prevents you from opening it again and messaging it. To find one, run `/tasks` and look at the row for finished subagents, which is labeled "Earlier in this session".